After a reorganization, an analyst moved from Rafael's pricing team to another department. She still appears among the people who can open the team's private Claude project, and Rafael wants the list to match who actually works on pricing.

Removing a member is part of project sharing on Claude's Team or Enterprise plans. It is done by a project member with "Can edit" permissions, the level that allows modifying instructions and knowledge and updating member settings. Rafael holds that level, so he follows these steps:

1. Open the project's "Share" menu.
2. Click the role to the right of the member's name.
3. Select "Remove access."

Once removed, the analyst can no longer access this project or its content.